Every outgoing Claude call from a veterinary clinic's appointment bot passes through one shared function that adds the host and headers. The clinic's contractor now wants those calls to go through a Google Cloud project and asks what that function must do differently.

For Claude Models on Google Cloud (Anthropic managed), three parts of a Claude API request change:

1. **Host.** Replace `https://api.anthropic.com` with the project-scoped base URL, `https://claude.googleapis.com/v1/projects/{project}/locations/global/workspaces/{workspace}/invoke`.
2. **Credentials.** Send a Google access token in an `Authorization: Bearer` header. The `x-api-key` header must not be sent.
3. **Workspace.** The workspace ID travels inside the URL, so the `anthropic-workspace-id` header must not be sent either.

The contractor therefore removes up to two headers, adds one, and rewrites the URL builder. The request body and the `anthropic-version` header stay as they were, though Messages and Token Counting requests have a lower size limit here.